**Does the server certificate of a Claude Enterprise MCP tunnel renew itself?**

*We deployed our MCP tunnel with Docker Compose and let the setup component create the certificates. I assumed the stack handles renewal for us. Is that right?*

With Docker Compose, it doesn't: scheduling the renewal is your job. The automatic case is Helm, where the chart schedules renewal.

The server certificate is what identifies your proxy, the part of the stack that connects to your MCP servers, to Anthropic. When the tunnel stack's setup component creates it, the certificate is valid for 90 days. An expired server certificate makes requests fail, so put a renewal schedule in place for your Docker Compose install well within that 90-day window. Upkeep is different for teams that supply their own certificates.